Because of a sore wrist, Arjun dictates much of what he says to Claude Code, but he still types file names and short corrections. The key that activates the microphone is the space bar, and he would like one that stays out of the way of his typing.

Claude Code 2.1.71 made that key rebindable. It added the `voice:pushToTalk` keybinding, which controls the voice activation key and is set in `keybindings.json`. The default is space.

For a replacement, modifier+letter combinations such as `meta+k` have zero typing interference. Arjun opens `keybindings.json` and binds `meta+k` to `voice:pushToTalk`, which moves voice activation from the space bar to that combination. If he leaves the binding alone, space remains the activation key.